A failed deploy that looks like a code bug is frequently a quota error or a rejection by an admission or policy layer, and the summary line is not enough to tell. Reading one representative failure's complete log is the way to find out. The fault may also lie in the deploy machinery instead of the change, a question answered by the deploy system's own queue and error rate, with `deploy.pipeline.state` and `deploy.queue.age` given as example metrics. Both practices appear among the first checks of `deploy-rollout.md`, the example triage reference in Anthropic's On-Call Kit.